Priya builds a note-taking assistant that talks to a remote Model Context Protocol (MCP) server over HTTP. Signing in works and reading notes works, but saving one fails, so her app shows "Something went wrong" and gives up.

The failure is a scope error: the access token lacks a permission that the operation needs. Under the MCP authorization specification (version 2026-07-28), a client meets scope-related errors at two moments, during initial authorization or at runtime as `insufficient_scope`:

```http
HTTP/1.1 403 Forbidden
WWW-Authenticate: Bearer error="insufficient_scope",
                         scope="files:write",
                         resource_metadata="https://mcp.example.com/.well-known/oauth-protected-resource",
                         error_description="File write permission required for this operation"
```

Clients SHOULD respond by requesting a new access token with an increased set of scopes, which is called the step-up authorization flow, or handle the error in another appropriate way. For Priya's app, stepping up means obtaining a token that includes `files:write` and then retrying the save.